Marta runs procurement for a small design studio and saves a copy of each vendor's privacy terms so that she can compare them by hand when something changes. For Claude, she had been pasting two long texts side by side and hunting for differences.

Anthropic already does most of this work. The Anthropic Privacy Center has an article called "Updates to our Privacy Policy" that keeps a running summary of changes to the Privacy Policy, each listed with its effective date. Anthropic says it reviews and updates the policy regularly and reports changes there as its products evolve. When Marta needs the earlier wording itself, she can open the Privacy Policy page and use the Previous Version link at the top to view the prior version.